**How to register a SPIRE trust domain with the Claude API**

Workload Identity Federation (WIF) lets a workload trade a token from its own identity system for an Anthropic access token. With SPIRE, the open-source reference implementation of the SPIFFE workload identity standard, that token is a JWT-SVID: a signed JWT whose `sub` claim is the workload's SPIFFE ID.

1. In the Claude Console, go to the Workload identity page at `platform.claude.com/keys/workload-identity`. Click **Connect workload** and pick **Custom OIDC**. The wizard takes you through three resources: a federation issuer, a service account and a federation rule. The issuer and rule values below are equally valid as input to the Admin API.

2. Register the issuer with the public URL of the SPIRE OIDC Discovery Provider, in `discovery` mode:

```json
{
  "name": "spire-prod",
  "issuer_url": "https://oidc-discovery.prod.example.com",
  "jwks": { "type": "discovery" }
}
```

Anthropic requests `/.well-known/openid-configuration` at that address, reads the `jwks_uri` in the response, and downloads the trust domain's signing keys from there.

3. Create the rule that maps the SPIFFE ID to the service account:

```json
{
  "name": "spire-inference-worker",
  "issuer_id": "fdis_...",
  "match": {
    "subject_prefix": "spiffe://prod.example.com/ns/inference/sa/worker",
    "audience": "https://api.anthropic.com"
  },
  "target": {
    "type": "service_account",
    "service_account_id": "svac_..."
  },
  "workspace_id": "wrkspc_...",
  "oauth_scope": "workspace:developer",
  "token_lifetime_seconds": 600
}
```

4. Copy the new rule's ID, which has the form `fdrl_...`, into the `ANTHROPIC_FEDERATION_RULE_ID` environment variable of the workload.